Omar is moving a maintenance script that checks agent sessions' attachments to his school district's Google Cloud setup. The old script put an Anthropic API key in the `Authorization` header, and he needs to know what goes there now.

On Google Cloud (Anthropic managed), the curl example for List Session Resources, a beta Managed Agents endpoint, still uses a bearer token, but the token comes from `gcloud`. The shell runs `gcloud auth application-default print-access-token` and inserts its output into the header:

```bash
curl https://claude.googleapis.com/v1/projects/$ANTHROPIC_GOOGLE_CLOUD_PROJECT/locations/global/workspaces/$ANTHROPIC_GOOGLE_CLOUD_WORKSPACE_ID/invoke/v1/sessions/$SESSION_ID/resources \
    -H 'anthropic-version: 2026-10-21' \
    -H 'anthropic-beta: managed-agents-2026-04-01' \
    -H "Authorization: Bearer $(gcloud auth application-default print-access-token)"
```

The other two headers carry the same values as on the direct Claude API: `anthropic-version` is `2026-10-21` and `anthropic-beta` is `managed-agents-2026-04-01`. Omar keeps those lines and replaces the URL and the token.